A museum's audio guide team writes exhibit descriptions with Claude Models on Google Cloud (Anthropic managed). Their C# developer installed `Anthropic.Vertex`, then noticed that it is meant for the Google managed offering, and needs to find the right client and a place for the workspace ID.

The Anthropic C# SDK supports the Anthropic managed offering through `AnthropicGoogleCloudClient`, which comes from the `Anthropic.GoogleCloud` NuGet package. This client is in beta.

There are two ways to provide the workspace ID. One is to set `WorkspaceId` on a `GoogleCloudClientOptions` value, an optional settings value for the client. The other is to set the `ANTHROPIC_GOOGLE_CLOUD_WORKSPACE_ID` environment variable.

The museum developer swaps the package reference to `Anthropic.GoogleCloud` and creates an `AnthropicGoogleCloudClient`. Because `GoogleCloudClientOptions` is optional, the team can supply the workspace ID through the environment variable alone.